Picking the first entry from a list of per-pod metric series is unsafe around deploys, because that entry may belong to a pod that no longer exists. The visible sign is a chart that goes flat following each deploy even though the deploy queue drains: it is usually displaying the final minutes of a dead pod. Combining all series in the query with max or sum, instead of selecting one by position, corrects it. This diagnosis is a correlation-table row in the deploy-rollout triage reference of Anthropic's On-Call Kit, illustrated by the fictional INC-149.